**Q: Our lookup tool matches a string argument exactly. It worked on Claude Opus 4.1 and now misses on Claude Opus 5.6. Ideas?**

Two changes can cause that. First, compared with Claude Opus 4.1, string parameters on Claude Opus 5.6 keep their leading and trailing newlines, so a value may arrive with a newline that your exact match doesn't expect. Check every tool that compares strings this way.

Second, compared with both Claude Opus 4.5 and 4.1, Claude Opus 5.6 might escape Unicode characters or forward slashes differently in tool calls. Read a tool call's `input` (`Input` in the C# and Go SDKs) with a standard JSON parser, and compare the parsed value instead of the raw text.